If a task on Claude Models on Google Cloud (Anthropic managed) calls for `usageAnalytics.list` or one of the `externalKeys.*` permissions, `roles/claude.user` falls short. Those IAM permissions are checked on the Anthropic organization, and the User role stops at workspace resources. The predefined role that includes organization-level permissions, on top of all that User offers, is Claude Admin (`roles/claude.admin`).